Tool builders sometimes face the reviewer question "How much did we learn about biology?", which measures their work by a basic science standard. The remedy is to label the project as technology development and begin with what it enables: experiments that can't currently be done, along with how many labs need them and for which applications. This case is the second of four common metric mismatches in Optimization Function Selection, a reference in the scientific-problem-selection skill of Anthropic's bio-research plugin.